Kwame is adapting the reference shopping agent for a wine retailer and needs a tool specific to that trade, plus a custom display for it. The quickest route looks like editing the shared core code and registering the tool there.

The commerce-architecture skill of the commerce-builder plugin says not to do that: a domain tool is not added to a core package of Anthropic's anthropics/commerce-agents repository. The role cores sit at `shopping-agent/core/shopping_agent/` and `merchant-agent/core/merchant_agent/`. A vertical, meaning a build for one line of business such as his, adds UI through `PresentationExtension` and keeps the rest in its own code.

Kwame's custom display therefore goes in through `PresentationExtension`, everything else specific to wine stays in his own project, and the core packages gain no domain tool.